Scientific Argumentation is a 15-minute phase of student-to-student discourse in the grades 9–12 science lessons of Anthropic's `k12-lesson-plan-creation` skill. The teacher probes and does not direct. Students cite specific data and quantitative evidence, and competing explanations or models are surfaced and evaluated. One question is required: "What evidence would make you change your mind?" The class always debriefs the quality of its argumentation along with the content, using prompts such as "Did we distinguish between a claim and evidence?"